A travel-itinerary builder's server hangs while finishing a tour company's account link, and the HTTP call times out. The developer avoided writing a retry, fearing that a second attempt would create a duplicate or break something.

In Linked billing, a Claude Platform OAuth beta feature, the authorization code sent to `https://auth.claude.com/v1/oauth/token` works once, yet sending it again after a timeout is safe. There are two possible outcomes. When the first attempt never reached `auth.claude.com`, the code is unused, and a retry within its 5 minutes succeeds. When the first attempt did get through, the retry returns `invalid_grant` and changes nothing.

The handler can therefore send the same code once more after a timeout. An `invalid_grant` reply is the signal to check whether the tour company ended up linked.